**One step or two to kill a background export?**

*I'm writing a "Stop" button for an agent on the Claude Messages API. An export is running as an async tool call, meaning I answered it with `status: "running"`. What must the button handler actually do?*

Two independent things. First, tell Claude that the call is over by putting a `failed` result in `messages`:

```json
{
  "type": "tool_result",
  "tool_use_id": "toolu_01",
  "content": "Job 7. This tool call was stopped before it finished. Its outcome is unknown.",
  "status": "failed"
}
```

Second, stop the export in your own code. The block above only changes what Claude reads in the conversation. It has no effect on the work itself, because your application is what runs async tool work, so an export that you don't stop yourself carries on.